For years, the infrastructure group at a semiconductor test lab has issued certificates for all of its internal services from an in-house authority. Now engineers want to query a private yield-report server from claude.ai, and the group would prefer to keep issuing certificates itself.

A Claude Enterprise MCP tunnel, which adds a private Model Context Protocol (MCP) server to claude.ai as a custom connector, supports this. Ordinarily the stack's `setup` component creates the server certificate for `mcp-proxy` and the certificate authority (CA) that signs it, and it uses the tunnel certificate API, which is in beta. When the lab supplies its own certificates, the setup component doesn't use that beta API.

The certificates still have to qualify. Both the CA and the server certificate are subject to the tunnel's certificate requirements, so the group checks those rules before issuing anything and tracks the expiry dates afterward.